Between the announcement that an outcome evaluation has started and the notice that its cycle has completed, a Claude Managed Agents (beta) session has a way to show that the evaluation is still in progress. An outcome here is the target that a `user.define_outcome` event sets for the agent. First comes `span.outcome_evaluation_start`. The heartbeat sent after it, while evaluation is underway, has the type `span.outcome_evaluation_ongoing`.